**Q: Entries in `audit.jsonl` have HMACs. So Claude Desktop on 3P will catch any tampering?**

It won't. When Claude Desktop on third-party (3P) has a signing key for a session, stored in the `.audit-key` file beside the log, each entry in the `audit.jsonl` session audit log carries a keyed hash (HMAC) linked to the signed entries before it. Without that key, entries are unsigned.

Two limits apply even when entries are signed. The app doesn't check the hashes, and the hashes don't reveal entries removed from the end of the file. To retain an audit trail, use the OpenTelemetry export to your own collector.